Delete Workspace Member, the Claude API endpoint for removing a user from a workspace, answers a successful call with HTTP status 200 and a JSON object of three fields. They are `type`, `user_id` (a string) and `workspace_id` (a string). An example response body:

```json
{
  "type": "workspace_member_deleted",
  "user_id": "user_01WxYzAbCdEfGhJkMnPqRsTu",
  "workspace_id": "wrkspc_01AbCdEfGhJkLmNpQrStUvWx"
}
```